**AfterShip Channels for TikTok Shop: An Overview**

AfterShip Channels for TikTok Shop is a plugin in the Claude marketplace. Its tagline, "List, sync & grow your TikTok Shop business", names three activities, and its listing says that the plugin brings multi-channel commerce and affiliate operations into Claude. Multi-channel commerce means selling through more than one sales channel. Affiliate operations, in this setting, are the work of finding creators and influencers to promote a seller's products.

On the commerce side, the listing describes three capabilities. A seller can publish DTC (direct-to-consumer) or Amazon products to a TikTok Shop. Inventory, orders and fulfillment can be kept in sync. The seller can also track how each TikTok Shop is performing.

The affiliate side concerns partners rather than stock. According to the listing, the plugin helps a seller discover relevant creators and influencers for affiliate promotion, find the right partners for the seller's products and video content, and prepare creator outreach. The listing presents this work as "a native part of your AI workflow".

The benefit claimed for combining the two sides is efficiency. In the listing's words, sellers "Get more done across your selling channels with less manual work and fewer tool switches." That statement is the listing's own claim about the plugin.